**Intended use of the nextflow-development skill**

The nextflow-development skill, which runs nf-core sequencing pipelines within the bio-research plugin in Anthropic's knowledge-work-plugins repository, is intended for educational and research purposes, its disclaimer says. It should not be considered production-ready without appropriate validation for the specific use case. The disclaimer makes users responsible for two things: ensuring that their computing environment meets pipeline requirements, and verifying analysis results.